Amara changes team model allowlists often at her trading firm, and she has been telling people to wait an hour for Claude Desktop to notice. She would like to control when the app asks her bootstrap server, the HTTPS endpoint that returns each user's configuration, for fresh settings.

The optional numeric `expiresAt` field does this. It is the Unix epoch time after which the client should re-fetch the document:

```json
{
  "inferenceModels": ["claude-opus-5", "claude-sonnet-5"],
  "expiresAt": 1778700000
}
```

The size of the number decides the unit. A number ≥ 10¹² is read as milliseconds, and a smaller number is read as seconds, so `1778700000` above counts as seconds. When `expiresAt` is left out, Claude Desktop caches the response for 1 hour, which is the delay Amara has been seeing. Her server can compute an earlier timestamp for each response.